**Rate limits, ramp limit and Priority Tier for Claude Sonnet 5.6**

Rate limits on the Claude API are shared between Claude Sonnet 5.6 and Claude Sonnet 5.5, and the sharing covers any custom limits. The ramp limit is separate: Claude Sonnet 5.6 has its own, which is why heavy traffic should be moved over gradually. Priority Tier is not supported on Claude Sonnet 5.6. Anyone who holds a Priority Tier commitment has to plan capacity for this model without counting on it.